An engineer at a podcast network needs two copies of the same software running side by side: the old link from Claude to the episode archive, and its successor. He wonders how to avoid tearing down the wrong one later.

When replacing an MCP tunnel marked "This is a beta tunnel" in Claude Enterprise, the new install gets its own name. He uses `mcp-tunnel-3` in place of `mcp-tunnel` in each step and command for the new install only, and keeps its files in their own directory. He follows the Helm or Docker Compose setup next to the old install, through the test tool call.

At removal time, the name and location decide the target. A removal command that names `mcp-tunnel-3` or runs in its directory acts on the new install. He must use the old install's own name, which is `mcp-tunnel` by default.